**Before you upgrade to `web_fetch_20260318`: what changes in data handling and what does not**

A team whose Messages API requests use the basic web fetch tool, `web_fetch_20250910`, may want the latest version. Web fetch is the tool that lets Claude read webpages and PDFs from URLs. This comparison covers `/v1/messages` requests that include it.

**Changes: default eligibility for two zero data retention (ZDR) arrangements.** Left in its default configuration, `web_fetch_20260318` is not eligible for Legacy ZDR or EFS ZDR. It shares this with every version from `web_fetch_20260209` on, because they all use dynamic filtering, in which Claude (4.6 and later models, and Claude Mythos Preview) runs code to discard irrelevant fetched content before it reaches the context window.

**Adjustable: the filtering itself.** One property disables it:

```json
{
  "type": "web_fetch_20260318",
  "name": "web_fetch",
  "allowed_callers": ["direct"]
}
```

With `allowed_callers` set to `["direct"]`, the feature behind the default exclusion is off. Its token savings go with it, so `max_content_tokens` is worth setting to limit large fetches.

**Unchanged: the HIPAA status.** Web fetch carries two separate statuses. For ZDR it is eligible, subject to restrictions on Covered Models and to the default exclusion above. For HIPAA it is not eligible, and that status is given for the tool with no exception by version.

**Unchanged: what publishers may keep.** The site that serves a page is a third party. Its publisher might retain request data, such as the URL that was fetched and the request metadata, according to its own policies. The tool's ZDR eligibility does not remove that possibility.